Construction projects at Ingrid's firm each get their own package of tools for Claude in Slack. She wants a script to create one at kickoff, rename it when the project is renamed, and remove it at handover.

The Claude Tag API (beta, Claude Enterprise plans) covers most of that. The package is a bundle, and these paths follow `https://api.anthropic.com/v1/organizations/claude_tag`:

- `GET /bundles` lists the bundles.
- `POST /bundles` creates one.
- `GET /bundles/{bundle_id}` reads its name, description and instructions.
- `POST /bundles/{bundle_id}` changes them, for example with `{"display_name": "Support and billing tools"}`. Fields left out keep their values.

Removal is the exception: a bundle is deleted in claude.ai, so handover needs a manual step. Two bundles can share a name, so if creation times out or returns a `5xx` error, she waits a minute and lists bundles before retrying.